**Q: My transcript viewer looks for PDF content in the `user` message that follows a Read tool result. Since upgrading the Claude Agent SDK for TypeScript, that message is gone. Where did the PDF go?**

It moved into the tool result. Version 0.3.243 of the Claude Agent SDK for TypeScript changed how the Read tool delivers PDF results: the `document` block now arrives inside the `tool_result` content instead of as a separate `user` message after it. Reads that use `pages` follow the same rule, with their page `image` blocks placed inside the `tool_result` content. Update the viewer to look through the `tool_result` content for both block types, `document` and `image`.